Signing in to the Claude Code CLI with your claude.ai account brings in that account's connectors automatically. It gives you a route to MCP (Model Context Protocol) servers, which supply Claude Code with tools beyond its built-in set, that begins on Claude.ai. The account must be the same one that holds the connectors, and the place to add them is claude.ai/customize/connectors.